`Anthropic\Messages\Model` holds model constants in the Anthropic SDK for PHP, the library for using the Claude API from PHP. One of them is `Model::CLAUDE_OPUS_5_6`. After a `use` statement imports `Model`, a constant can be passed as the `model` argument of `$client->messages->create()`, where `$client` is an `Anthropic\Client`:

```php
use Anthropic\Messages\Model;

$message = $client->messages->create(
  maxTokens: 1024,
  messages: [['role' => 'user', 'content' => 'Hello, Claude']],
  model: Model::CLAUDE_OPUS_5_6,
);
```